With Gusto connected, the cash-flow-snapshot skill in Anthropic's Small Business plugin reads the date of the next payroll run, its expected amount and the regular pay-schedule cadence. These replace any inference of payroll from recurring transactions. If Gusto and the ledger give different payroll figures, the skill tells Claude to trust Gusto for both timing and amount and to state in the output that it did so.